`ant beta:files list` is the `ant` CLI command for listing Files API files, and it can be limited to one Claude Managed Agents (beta) session. The `--scope-id` flag takes the session ID, and the `--beta` flag supplies the `managed-agents-2026-04-01` header that this filter requires:

```
ant beta:files list --scope-id <session_id> --beta managed-agents-2026-04-01
```